Taking inventory of the AWS Glue Data Catalog and discovering assets are tasks named in the description of one Claude marketplace plugin. Work with managed Iceberg tables on S3 Tables is stated in that same description as part of what the plugin covers. Both claims come from the marketplace listing for the plugin named AWS Data Analytics.